A meal-kit company named one of its MCP tunnel installs `recipes-tunnel`. During a token leak check in Claude Enterprise, the engineer copies the command that prints a certificate authority (CA) fingerprint and notices that it says `mcp-tunnel`.

Unless a step says otherwise, Helm commands in the leak response use `values.yaml` and the name `mcp-tunnel`. An install with another install name substitutes its own, here `recipes-tunnel`, in each of its steps and commands, including those on linked pages.

When printing CA fingerprints, the engineer targets each install separately. On Helm, that means the install's own name and its own cluster context. On Docker Compose, commands run in the install's deployment directory, so each install's fingerprint is printed from its own directory.